Prompt caching on the Claude API changes the price of repeated input and leaves the sending of it as it was. An agentic task still transmits the system prompt, tool definitions and every prior turn with each request. The difference is in billing: whatever is already cached is charged at the model's cache-read rate in place of the base input rate. That rate is a small fraction of base input and varies by model.